Each time Claude picks up a long agent task in a fresh context window, it risks repeating work it already did, such as getting servers started and running the test suites and linters. That repetition is avoided by prompting Claude to capture those steps in a setup script. Anthropic's prompting guidance for multi-window tasks gives `init.sh` as a sample name for the script.